**Q: Our team runs an in-house ticketing service that nobody else uses. I thought Claude's connectors only worked with servers that outside vendors publish. Are we out of luck?**

You aren't limited to third-party servers. To integrate Claude with proprietary tools and services, a developer can build a custom remote MCP server. MCP is the Model Context Protocol, and a remote MCP server is one hosted on the internet that exposes tools, prompts and resources for Claude to use. Such servers can integrate with any API-enabled service. Custom Connectors, the bridge between Claude and remote MCP servers, work both with existing servers from third-party developers and with servers you build yourself. Once yours is hosted, add its complete URL through "Add custom connector" in Claude's Connectors settings.